**`git remote get-url origin` in a Claude Code status line**

The clickable-link example for the Claude Code status line (the script-driven bar at the bottom of the interface) starts from `git remote get-url origin`. It rewrites an SSH remote to HTTPS by swapping `git@github.com:` for `https://github.com/`, removes the trailing `.git`, and takes the URL's basename as the link text. When no remote URL comes back, only the model name is printed. In Bash:

```bash
REMOTE=$(git remote get-url origin 2>/dev/null | sed 's/git@github.com:/https:\/\/github.com\//' | sed 's/\.git$//')

if [ -n "$REMOTE" ]; then
    REPO_NAME=$(basename "$REMOTE")
    printf '%b' "[$MODEL] 🔗 \e]8;;${REMOTE}\a${REPO_NAME}\e]8;;\a\n"
else
    echo "[$MODEL]"
fi
```